Silence on the Compliance API Activity Feed after a Claude Enterprise plugin version was scanned can mean that the content scan ended `errored`, an outcome that is never logged as an event. The feed reports only scans that reach `status: completed`, and it reports all of them regardless of the `assessment` they produced. The event for those finished scans is `claude_plugin_security_scan_completed`.